`ANTHROPIC_API_KEY` wins over `ANTHROPIC_AUTH_TOKEN` when both environment variables are set for Claude API access. This affects the `ant` CLI command `ant auth print-credentials --env`, whose output sets the token variable. Unset the API key before evaluating that output so that the OAuth token is the credential in use.

```sh
unset ANTHROPIC_API_KEY
set -a; eval "$(ant auth print-credentials --env)"; set +a
```